**Reference card: streaming events and `stop_reason` (Claude Messages API, Python SDK)**

`stop_reason` tells an application why Claude stopped generating, with values such as `end_turn`, `max_tokens` and `tool_use`. A streamed response arrives as a series of events, and only one event type delivers the value.

| Event | `stop_reason` |
| --- | --- |
| `message_start` (the first event) | `null` |
| `message_delta` | The actual value, read in Python as `event.delta.stop_reason` |
| Every other event type | Not provided |

**Minimal reader**

```python
client = anthropic.Anthropic()

with client.messages.stream(
    model="claude-opus-5-6",
    max_tokens=1024,
    messages=[{"role": "user", "content": "Hello!"}],
) as stream:
    for event in stream:
        if event.type == "message_delta":
            stop_reason = event.delta.stop_reason
            if stop_reason:
                print(f"Stream ended with: {stop_reason}")
```

Two conditions guard the `print` call. The first filters on `event.type`, because no event besides `message_delta` supplies the reason. The second, `if stop_reason:`, prints only when the field holds a value.

**When this reader becomes necessary**

At `max_tokens=1024`, streaming is optional. The Anthropic Python SDK makes it mandatory once `max_tokens` goes above roughly 21k. That leaves two options for a request that needs long output:

- Stay non-streaming and keep the limit under the threshold, for example `max_tokens=20000`. The reason is then available as `response.stop_reason` on the returned message.
- Ask for more than about 21k tokens and stream the request. The reason then comes from the `message_delta` event, as in the code above.

**Common slip**

Recording the field from `message_start` yields `null` for every request, whether the response later finishes naturally or runs into its `max_tokens` limit.